Hoping to steer a car-parts catalog agent, a developer plans to give each tool of the team's GitHub server a nickname, a short note and an on/off switch.

Only the switch has a home in Claude Managed Agents. Its beta MCP (Model Context Protocol) connector controls tool availability on the `mcp_toolset` entry: the `default_config` object sets the default for the server's tools, and the `configs` array holds per-tool entries. Such an entry accepts just `name`, `enabled` and `permission_policy`, the last of which governs user approval. `name` is no nickname; it must be the bare tool name as the server reports it.

```json
{
  "type": "mcp_toolset",
  "mcp_server_name": "github",
  "default_config": { "enabled": false },
  "configs": [{ "name": "get_issue", "enabled": true }]
}
```

Here everything is off by default, and `get_issue` is switched on.